Marta writes the Rust backend for a translation agency. One of her agents is already working on a job, and she needs to hand it one more file. She types `create`, as she did for other objects, and her editor offers nothing by that name.

In the Anthropic Rust SDK (anthropic-sdk-rust), the items attached to a Managed Agents session are its resources, handled by the beta accessor `client.beta().sessions().resources()`. It has five methods: `retrieve`, `update`, `list`, `delete` and `add`. There is no `create`; attaching is done with `add`.

```rust
// params: ResourceAddParams
client.beta().sessions().resources().add(params).await
```

The call sends `POST /v1/sessions/{session_id}/resources`. Awaiting it gives Marta a `BetaManagedAgentsFileResource`, so that is the type her code should expect after attaching the file.